When a user pairs a new thermostat, a smart-home assistant on the Claude API rebuilds its tool list and patches its instructions. Each rebuild alters the start of the request, and the prompt cache, which matches on that prefix, is lost.

Most edits to `system` or `tools` have an append-only form that leaves the cached prefix intact:

- For new instructions, add a mid-conversation system message, which is a `role: "system"` message inside `messages`, instead of editing `system`.
- For devices that come and go, send `tool_addition` / `tool_removal` blocks instead of editing `tools`.
- For text that should not persist, such as a note that the front door is open right now, use a turn-scoped reminder (`clear_at`).

Availability of each form varies by model, so confirm that the assistant's model supports the one needed.